**Q: In the tinyshop sample from claude-cookbooks, the staff panel is hidden from customers. I assume that hiding is what enforces permissions?**

Hiding the panel is not what the rules rely on. Rule 34 in the `RULES.md` of tinyshop, a made-up shop service in Anthropic's claude-cookbooks repository, says the web page shows its staff panel only to staff and admins, and then adds: "The server checks every action anyway."

The permissions themselves come from rules 1 and 2. A customer reads only their own orders, staff and admins read any order, and nobody else reads any order. Refunds, imports, and exports of data about more than one customer are reserved for staff and admins.